# Reference card: the three switches inside `multiagent`

Claude Managed Agents (beta, header `anthropic-beta: managed-agents-2026-04-01`) configures multi-agent work through one object on the CreateAgent request body, `multiagent`. Its `type` is `"multiagent_20261001"`. An agent that already exists may carry the older `coordinator` type instead.

The object has three optional members, and each is written as `{"type": "enabled"}` or `{"type": "disabled"}`.

| Member | State when omitted | Settings once enabled |
| --- | --- | --- |
| `workflows` | enabled | optional `predefined_agents`, `inline_agents` |
| `subagents` | enabled | optional `predefined_agents`, `inline_agents` |
| `advisor` | disabled | `model` is required |

**`predefined_agents`** is a list of up to 20 entries. Three spellings are valid, and one list may combine them:

1. A plain ID string, such as `"agent_abc123"`.
2. An object with `type`, `id` and an optional `version`, such as `{"type": "agent", "id": "agent_def456", "version": 4}`.
3. The self entry, `{"type": "self"}`.

**`inline_agents`** is another enabled/disabled switch, and it starts out enabled. Disabling it while `predefined_agents` is empty gets a 400 response, so a request that turns it off has to list at least one predefined entry.

The value below attaches a predefined list to `workflows` rather than to `subagents`, turns inline agents off for workflows, and disables subagents altogether. The advisor is not mentioned, so it stays off.

```json
{
  "type": "multiagent_20261001",
  "workflows": {
    "type": "enabled",
    "predefined_agents": [
      { "type": "self" },
      { "type": "agent", "id": "agent_def456" }
    ],
    "inline_agents": { "type": "disabled" }
  },
  "subagents": { "type": "disabled" }
}
```

The second entry leaves `version` out, which the object form allows.